At a planning meeting, the head of engineering at a software company suggests putting AI-driven attacks on next year's list of risks, since they seem some way off. His code has passed scanners and human review for a long time. Anthropic's guide "Zero Trust for AI agents" disagrees with the timing. On AI-accelerated threats it states, "This is not a future concern." Its reason is that models can already find serious vulnerabilities that traditional tooling and human reviewers have missed for years. A clean record from his existing scanners and reviewers therefore does not, by the guide's reasoning, show that his code lacks flaws a model could find today. Anthropic treats the capability as present, which argues against deferring the item.